**A user message with a document block and a text block**

A user message in the Claude API can hold a list of content blocks, and that is how a question about a PDF is put to Claude. The document block containing the PDF comes first, and a text block with the instruction follows it in the same message. This Python list is the content of one such message, with `file_bytes` as the base64-encoded PDF:

```python
[
    {
        "type": "document",
        "source": {
            "type": "base64",
            "media_type": "application/pdf",
            "data": file_bytes,
        },
    },
    {"type": "text", "text": "Summarize the document in one sentence"},
]
```